**Test plan for a hand-written browser toolset executor**

The component under test is an executor, the code that performs Claude's browser actions when an application handles calls from the Claude API's browser use tool (`browser_toolset_20260801`) itself. The toolset is made of member tools such as `navigate`, `read_page`, `left_click`, `type` and `screenshot`, and Claude often calls several of them in one turn. Each case below feeds the executor a fake assistant turn and inspects the `user` message it builds.

| Case | Input turn | Expected behavior |
|---|---|---|
| Dispatch | One `tool_use` block with `"toolset_name": "browser"` and `name` set to `read_page` | The executor picks its handler from `name` and reads `input` as that member's parameters only. |
| Ordering | `navigate`, `type`, `screenshot` | The handlers run in exactly that sequence. |
| Completeness | Five calls | The next `user` message holds five `tool_result` blocks, one per call. |
| Echo | Any turn | Each `tool_result`, successful or failed, carries `"toolset_name": "browser"`. |
| Failure | `navigate`, `left_click` (throws), `type`, `screenshot` | See below. |

The completeness case matters most in production, because the API rejects the next request if even one call has no result.

The failure case needs four assertions:

1. The `navigate` result is a normal one.
2. The `left_click` result has `is_error: true` and describes what went wrong.
3. The `type` and `screenshot` handlers are never invoked.
4. Both skipped calls are still answered with `is_error: true` and this text, compared character for character:

```text
Not executed: an earlier action in this turn failed.
```

A variant in which the first call throws confirms that every later call in the turn receives that same text.